**Narrowing a federation rule, one constraint at a time**

A federation rule in Workload Identity Federation (WIF) decides which GitHub Actions runs may exchange their identity token for an Anthropic access token. Its `match` block compares the token's `sub` claim with `subject_prefix` and compares other claims with the entries under `claims`. The block should be no wider than the use case demands, and tightening a loose rule in stages shows what each constraint contributes.

The loosest starting point is `subject_prefix: "repo:your-org/*"` with nothing else. Every repository in the organization passes it. So do `pull_request` runs triggered from forks, because no `ref` is constrained, which means a person who can merely open a pull request against a matching repository could obtain a federated Anthropic token.

The first stage names the repository. With `repo:your-org/your-repo:*`, the organization's other repositories stop matching. The second stage names a protected branch: `"ref": "refs/heads/main"` under `claims`, or the release branch in its place, shuts out feature branches and pull-request runs. The third stage states the owner outright. An entry of `"repository_owner": "your-org"` may look redundant beside the prefix, but it is defense in depth against edge cases in parsing `sub`.

```json
"match": {
  "subject_prefix": "repo:your-org/your-repo:*",
  "audience": "https://api.anthropic.com",
  "claims": {
    "ref": "refs/heads/main",
    "repository_owner": "your-org"
  }
}
```

That accounts for three of the four available pins. The fourth targets a deployment environment and suits deploy jobs. The four divide evenly between the two fields: repository and environment are expressed in `subject_prefix`, while branch and owner are expressed in `claims`.